**`client.beta.models.list()` in `@anthropic-ai/sdk` 1.0.0**

`client.beta.models.list()` lists Claude models in the TypeScript SDK and takes a `betas` array of beta headers to send. Version 1.0.0 is the first to use API version `2026-10-21`, and in it this call replaces `client.models.list({ betas: [beta] })`. The non-beta parameter types `Anthropic.ModelRetrieveParams` and `Anthropic.ModelListParams` no longer have a `betas` property.

```typescript
const page = await client.beta.models.list({ betas: [beta] });
```